**When I pop a long Claude Code prompt out to my own editor with Ctrl+G, it's supposed to land on the line I was on, isn't it?**

Yes, with one condition. Ctrl+G opens the external editor, and Claude Code 2.1.286 improved it so that the editor opens on the line your cursor is on in the prompt. The improvement applies to editors that take a line number. With such an editor, if the cursor sits partway down a multi-line prompt when you press Ctrl+G, the editor opens at that same line.